**The requested model, revisited after a fallback**

The requested model is the Claude model that a request first named, before a refusal passed the turn to a fallback model. If the conversation later returns to it, it reads two sets of thinking: its own and the fallback model's. Take Claude Opus 5.5 declining and Claude Opus 5 answering: back on Claude Opus 5.5, the reasoning of both is read, unless that pairing is an exception. The exceptions are the model pairs that work only on the cloud platforms listed under Preserved thinking, so check that list for your pair.